**Q: One of my Claude subagents throws an exception. Does the orchestration-mode example abort everything at that point?**

It keeps going. Orchestration mode is a session mode built on the Claude API that fans a task out to parallel subagents, and its fan-out isolates failures. In the Python version, each prompt is run inside a `try` block:

```python
return journaled(prompt, lambda: run_subagent(model, prompt))
```

Here `run_subagent` is the nested agent loop for one subtask, and `journaled` returns a stored result for that prompt or computes one. An `except Exception` clause follows the call and returns an error string in place of that subagent's result. The broken worker degrades to that string while the rest of the run continues.